Support staff at an internet provider report that one customer's troubleshooting chat felt slow. The Java backend makes a separate Claude call for every turn over a shared client, and the developer has been matching traces to chats by comparing timestamps.

OpenTelemetry tracing in the Anthropic Java SDK accepts a conversation ID, a string the application chooses to label a call with the conversation it belongs to. It is set in the request options of one call, by nesting `OpenTelemetryRequestOptions` inside `RequestOptions`:

```java
import com.anthropic.core.RequestOptions;
import com.anthropic.core.opentelemetry.OpenTelemetryRequestOptions;

var message = client.messages().create(params, RequestOptions.builder()
    .openTelemetry(OpenTelemetryRequestOptions.builder().conversationId("conv_42").build())
    .build());
```

The options object is the second argument to `client.messages().create`, after the message `params`. Since it applies to that single call, the developer passes the chat's own ID in place of `"conv_42"` on every turn, and the shared client continues to serve all customers.